**Reviewer's checklist: accepting a benchmark of Claude API message threads**

A message thread (the `thread` request field) lets each call after a conversation's first upload only its new messages instead of the full history. Someone has submitted numbers claiming that it helps, or that it does not. Ask these five questions before trusting either result. TTFT means time to first token, and a continue is a call that carries on an existing thread.

1. **Were whole conversations run?** Each continue depends on the ID of the response before it, so isolated requests cannot exercise a thread. Valid numbers come from an eval or from the application's own timing.
2. **Was prompt caching on in both arms?** The threaded and unthreaded versions both need it. Otherwise the comparison mixes two effects.
3. **Is there evidence that the API accepted `thread`?** The byte size of a conversation's second request is the check, and it belongs before any timing run.
4. **When did the clock start, and on which network?** It has to start before the request is sent, and the traffic has to travel over production's uplink. The upload of the conversation is what a thread removes, so a late clock or a different connection leaves the effect out of the measurement.
5. **Which calls does the TTFT figure cover?** It should cover the calls after each conversation's first, with failed continues and retries included. Request bytes per call should appear in the adjacent column, because bytes vary far less than seconds do.

Return the benchmark for a rerun if any answer is "no" or "unknown".